**Q: First time using Claude Managed Agents from Python. What do I pass to make a place for my agent's long-term notes, and what comes back?**

That place is a memory store (public beta), a workspace-scoped collection of text documents that persists across sessions. Pass a `name` and a `description`:

```python
store = client.beta.memory_stores.create(
    name="User Preferences",
    description="Per-user preferences and project context.",
)
print(store.id)  # memstore_01Hx...
```

The returned object has an `id` beginning with `memstore_`, which you use when attaching the store to a session. Take care with `description`: it is passed to the agent so that it knows what the store contains. Write it for the model, stating what is inside, and not as a label for colleagues.